Anthropic's Claude Managed Agents task set was used to measure the upgrade from Claude Haiku 4.5 to Claude Haiku 5.5, with one run per model. Claude Haiku 4.5, as served, passed 62% of attempts at $0.041 USD in token cost per attempt. Claude Haiku 5.5 at `medium` effort, the setting for how much the model thinks, calls tools, and self-verifies, passed 93% at about $0.010 USD per attempt. With cheaper attempts and more of them passing, the cost per passed attempt was about 84% lower.